Someone who wants to record a screen and have context for an issue collected automatically can find a Claude Marketplace entry described for exactly that job. That entry is Jam. Its page lives at the address claude.com/marketplace/plugins/jam, and adding it is done by pressing the button labeled "Add to Claude" on that page.